A full re-export at a library's research-help chatbot on the Claude API contains a record that the nightly sync never captured. The sync asks the Compliance API Activity Feed for yesterday's date range only, with a few minutes of margin that has sufficed for other activity types.

The missing record is an Access Transparency event. `anthropic_access` events (human views by Anthropic personnel) and `cmek_preserve` events (content preservation) do not follow the feed's usual 1-minute indexing lag. One can become visible up to 2 business days after its `created_at`, when the sync has already moved past that window. The fix is to overlap consecutive windows by at least 2 business days for these two types: each run sets `created_at.gte` at least that far before the previous run's `created_at.lt`. Repeated events can be recognized by `id`, the activity's unique identifier.